Activity Feed data about Security posture in claude.ai can include a record of who made an attestation, meaning who recorded the organization's standing on a security control. This record is separate from the attestation, and it never includes the comment, the written answer saved with the attestation. Four events leave it in place: clearing the attestation, replacing the attestation, deleting the account that attested, and deleting the organization.